**Worked example: a session with a mod in Claude Code 2.1.318**

This example follows one developer through a Claude Code session to show three changes from version 2.1.318. It involves a mod, which Claude Code can write during a session, and an MCP tool, which is a tool supplied by an MCP server.

**Turning the mod on.** Claude Code writes a mod and asks the developer whether to turn it on. She agrees. Since 2.1.318, Claude Code keeps a record of the answer given to that question.

**Attaching content to a prompt.** The mod attaches something at `prompt.submit`. Before the change, the attachment went out as a system message. In 2.1.318 it remains in the user's turn.

**Running a side job.** The mod has a quick job to do and calls `$.model.fork`. It sets the new `effort` option to `low`. The session's own effort level makes no difference, because the option lets the side job run at `low` whatever the session uses. When the result comes back, it reports the effort that was sent.

**Calling a tool too early.** Later in the session, an MCP tool is called before it has been loaded. The call produces an error, and in 2.1.318 it returns the tool's input schema, the description of the input that the tool accepts.